**Does the API send old and new result blocks side by side?**

*I was hoping for a grace period: switch from `code_execution_20250522` to a current tool version now, keep reading `code_execution_result`, and update the parser later.*

That plan won't work, because the old blocks are replaced rather than duplicated. Once a request uses `code_execution_20250825` or a later version of Claude's code execution tool, the API no longer sends the `code_execution_result` blocks that carried Python output under the legacy tool. It sends new response types: `bash_code_execution_result` for Bash commands and `text_editor_code_execution_*_result` for file operations. A parser that matches only the legacy name will have nothing to match, so ship the parser update together with the `type` change.